Draft-only mode is how the outreach-composer skill in Anthropic's Small Business plugin works when no mail connector is available. The skill tells Claude to deliver copy formatted to paste into the owner's own email and to say so without apology:

```
No mail connector, so these are drafts to paste into your own email. Send order
and timing are noted on each — I'll track what went out if you tell me.
```

Each message carries a plain header with its send day so the owner can work the sequence manually.